**Four tool families in the General Translation connector, compared**

Claude works with projects on General Translation, an AI localization platform, through a connector whose tools can be sorted by what they act on.

*Projects and branches.* This family handles how a project is organized. With the connector, Claude manages branches, file versions and tags, and the relevant tools include `create_project`, `get_project`, `create_branch`, `list_branches` and `list_branch_files`.

*Files and jobs.* Where the first family deals with structure, this one deals with the content being translated and the work done on it. Its tools include `create_file_uploads`, `create_asset_uploads`, `get_file_content`, `get_file_status` and `get_job`.

*Context.* Context is the guidance that shapes translations rather than the text being translated: glossaries, term translations and custom instructions. Claude can build and edit it. Tools for setting it up and moving it include `create_context_group`, `assign_context_group`, `generate_project_context`, `import_context_content` and `export_context_content`. Removal tools exist too, namely `delete_context_group`, `delete_context_glossary_entry`, `delete_context_glossary_translation` and `delete_context_custom_prompt`.

*Google Drive.* The last family differs in the kind of document involved. Through the Google Drive integration, Claude translates Google Docs, Slides and Sheets, and `get_google_drive_context` and `get_google_drive_translation_status` are the tools named for it.

The names follow a visible pattern: each starts with a verb such as `create`, `get`, `list`, `delete`, `import` or `export`, followed by the object that the tool acts on.